Catching errors by kind is the pattern that the Claude API SDKs offer for sorting failed requests. A handler can match one error code, such as `enforced_spend_limit_reached`. It can match one HTTP status, such as 429. It can match a connection failure, where no response came back. A final branch can take every other error response. Each kind has its own branch, and narrow branches go before broad ones. The classes used in this pattern need the latest version of the SDK.